**Showing progress while waiting for structured data**

Users of Jonas's command-line tool stare at a blank terminal while Claude generates a result. He would like text to appear as it is produced, but he fears losing the typed object his program needs at the end.

He can have both, because structured outputs work with streaming in the Anthropic Ruby SDK. He passes the same `output_config` to `messages.stream`, where `Output` is his `Anthropic::BaseModel` class describing the format:

```ruby
stream = anthropic.messages.stream(
  model: "claude-sonnet-5-6",
  max_tokens: 1024,
  messages: [{role: "user", content: "give me some famous numbers"}],
  output_config: {format: Output}
)

stream.text.each { |text| print(text) }

stream.accumulated_message.parsed_output
```

The loop prints the raw text piece by piece. The parsed `Output` instance is available after the stream completes, so Jonas reads it from the accumulated message, the full `Message` assembled from the stream, once the printing has finished.